The Hive plugin for Claude connects Claude to a user's Hive workspace. Through that connection Claude can both find and update records. The marketplace listing names projects, actions, comments, approvals, goals, resources, timesheets and CRM records as the kinds of data covered, and it ends the list with "and more", so those eight types are not the full set.